**Agent, environment and session lifetimes in Claude Managed Agents**

An agent in Claude Managed Agents holds the model, system prompt, tools, MCP servers and skills. An environment is a container template covering packages and network access. Both are created once and reused across runs. A session, the running instance of an agent inside an environment, is different: each conversation gets a new one. In the Python SDK, `client.beta.agents.create` and `client.beta.environments.create` belong to one-time setup, while `client.beta.sessions.create` runs for every conversation and refers back to the existing IDs.

```python
session = client.beta.sessions.create(
    environment_id=env.id,
    agent={"type": "agent", "id": agent.id, "version": agent.version},
    title="Sales analysis",
)
```